# Messages between Claude Code sessions, and from MCP servers

One person can have several Claude Code sessions, some of them on different computers, and Claude can send messages between them. Claude Code 2.1.361, released on January 6, 2027, added controls over that traffic and one new kind of notification.

**Asking before crossing machines.** The `isolatePeerMachines` setting makes Claude Code ask you before Claude messages your sessions on other computers. The release gave this setting an option in `/config`. It also added a way to stop the setting's prompt for the current session.

**Letting heavy traffic through.** Three patterns of messages between your sessions are covered by the `crossSessionLoopGuard` setting: long exchanges, bursts and repeats. The release added the setting, along with a `/config` option, so that you can let these patterns through. For a cloud environment it added a variable, `CLAUDE_CODE_CROSS_SESSION_LOOP_GUARD`, which changes the limit on long exchanges between sessions there.

The two settings answer different questions. `isolatePeerMachines` concerns where a message goes, namely to a session on another computer, while `crossSessionLoopGuard` concerns the length, pace and repetition of the messages.

**Hearing back from MCP servers.** A Model Context Protocol (MCP) server can run a task in the background. Version 2.1.361 added background MCP tasks to sessions started with `claude remote-control`, so Claude is told when the server's task finishes.